**Why a Claude Platform on AWS workspace is unreachable from another region's endpoint**

Suppose a developer calls the `us-west-2` endpoint of Claude Platform on AWS to create a workspace, then tries to use that workspace through a different region's endpoint. The second step is not possible, because access is limited to `us-west-2`. The endpoint chosen for the create call decided the region, and a workspace has a single one. This rule is part of workspace scoping: each workspace is bound to one AWS region.